**`best_effort` and continued responses: the exceptions**

`best_effort` mode in Claude's fallback credit beta normally serves a retry at the normal price when the refusal's token fails. Continued responses, where the retry sends the refused output back, are the exception. If the token fails, models that reject prefill return a 400 error, and `strict` mode returns a 400 for a failed continuation as well. If the request can't be continued at all, both modes return a 400. That is why the reason `continuation_excluded` is never returned.